**Why per-group plugin numbers can exceed the organization total**

Adding the plugin usage of all RBAC groups may produce a larger figure than the organization-level total, and that outcome is expected. Each user counts toward all groups they belonged to at any moment of a covered UTC day, so groups overlap instead of dividing users exclusively. This happens in the beta organization analytics of the Claude API when `GET /v1/organizations/analytics/plugins` is called with the `rbac_group_id` grouping:

```
group_by[]=rbac_group_id
```